**My company has Claude Team. My Cowork settings only list one choice under "Preferred browser". Is my install broken?**

It may be an organization setting. On Team and Enterprise plans, your organization's owner controls whether the Claude Cowork built-in browser and Claude in Chrome are available. The **Preferred browser** setting, found under **Settings > Cowork** in the Claude Desktop app, offers "Built-in browser" (Claude's own browser in the side panel) and "Chrome (Claude in Chrome)" (the extension in your own Chrome browser). If one of these options is missing, or you don't see the built-in browser at all, contact your admin.